Guests at a ski resort chat with a concierge bot that reasons before answering and calls a lift-status tool. The developer sees cache hits hold while tool outputs flow back, and wants to know whether a guest typing "and the bunny slope?" will break them.

When Claude's thinking is combined with prompt caching on the Claude API, the answer depends on what the user message contains and which model runs. A user message made only of tool results leaves the cache valid. A message with any other content keeps it valid only on models that preserve earlier thinking blocks: Claude Opus 4.5 and later Opus models, Claude Sonnet 4.6 and later Sonnet models, Claude Haiku 5.5, and every Claude Fable and Claude Mythos model. On other models, the guest's typed text strips all previous thinking blocks from context and invalidates the cache.